**Four mistaken beliefs about newer models on self-hosted Claude Managed Agents**

A self-hosted Claude Managed Agents server can run a model that is newer than the server's own release. The work involved depends on `inference.provider`, the setting that decides where model calls go.

*"The procedure is the same everywhere."* There are three cases. The Claude API (`anthropic`) and Amazon Bedrock (`bedrock`) usually require nothing. Claude Models on Google Cloud (Google managed) (`vertex`) and Microsoft Foundry (`foundry`) require the model in `model_id_overrides`. A model gateway that you run (`gateway`) requires it in `model_map`. Whenever a setting changes, restart the servers.

*"My Foundry account uses the Claude API ID, so there is nothing to override."* The newer model still has to appear in `model_id_overrides`. Map the Claude API ID to itself. The same holds on `vertex`.

*"`model_map` is only for unusual models."* Under `gateway`, every model belongs in `model_map`. A newer model is one more addition of the ordinary kind.

*"On `anthropic` or `bedrock`, a newer model always works, and without the model list it never can."* Both halves are wrong. On these two providers the server discovers a newer model by reading the provider's model list, which is why settings usually stay untouched. Discovery can fail, though, and then saving an agent returns `model is not supported`. When the reason is that the server can't read the list, adding a model entry to the server's settings lets it use the model with no list at all.